**Troubleshooting: 400 error when continuing a cut-off Claude response**

*Symptom.* An application continues truncated responses by sending the partial text back to the Claude API as the last message, in the assistant role. It worked on `claude-haiku-4-5`. After a switch to Claude Haiku 5.5, the continuation request fails with a 400 error.

*Cause.* A request that ends with an assistant message for Claude to carry on is called an assistant-message prefill. The legacy Claude Haiku 4.5 is the only model that accepts it. Claude Haiku 5.5 shares the Haiku name but rejects prefill, so continuation code that runs on the legacy model fails on the current one.

*What does not help.* Moving to a different current model leaves the error in place. Claude Opus 5.5, Claude Sonnet 5.5 and Claude Fable 5.1 return the same 400 as Claude Haiku 5.5 whenever the final message in the request is an assistant message.

*Fix.* On a current model, ask for the rest of the response with a new user turn instead of a prefill. In the message format of the Anthropic Python SDK, that turn can look like this:

```python
{"role": "user", "content": "Continue exactly where you left off."}
```

With this turn in last position, the request ends with a user message, so it is no longer the kind of request that current models reject.